A library cataloger's fuzzy-matching script treats "Edwin Aldrin" and "Buzz Aldrin" as two people, so his graph shows two nodes for one astronaut. He has been adding special cases by hand.

The fix is Claude-driven entity resolution, shown in the Claude Cookbook guide "Knowledge graph construction with Claude". Resolution collapses surface forms, the different ways documents name the same thing, into one canonical node. In the guide's pipeline, `claude-sonnet-5-5` clusters the surface forms and uses the descriptions produced during extraction as context, so the decision rests on more than spelling. That caught "Edwin Aldrin" → "Buzz Aldrin", a case that string similarity misses entirely. For a large catalog, the cataloger should first group candidates by cheap signals such as last name, because the resolution prompt is suited to blocks of 50–100, not ten thousand names.